**The iteration mindset when working with Claude**

The iteration mindset is the recognition that a first prompt to Claude rarely produces a perfect result, and that this is fine. Under this view the initial prompt opens a conversation and is not a one-shot request. Effective Claude users treat the first draft as a starting point: they review what Claude produced, pick out what is working and what is not, and then refine.